Save as Artifact is one of the options that appear when a user hovers over an inline visual Claude created in the Claude app, on web or desktop at claude.ai. It is the choice for keeping something interactive, such as a clickable correlation matrix built from a CSV, to share with collaborators. The hover options also include copying the visual as an image, which suits slides.